Context editing is a beta Claude API feature that the Anthropic Java SDK enables through a beta header on a `client.beta().messages().create(...)` call. The result is a `BetaMessage`. Imports matter: `BetaMessage` and this variant of `MessageCreateParams` live in `com.anthropic.models.beta.messages`, while `AnthropicBeta` lives in `com.anthropic.models.beta`. The example is a JDK 25 compact source file.

```java
import com.anthropic.client.AnthropicClient;
import com.anthropic.client.okhttp.AnthropicOkHttpClient;
import com.anthropic.models.beta.AnthropicBeta;
import com.anthropic.models.beta.messages.BetaMessage;
import com.anthropic.models.beta.messages.MessageCreateParams;
import com.anthropic.models.messages.Model;

void main() {
    AnthropicClient client = AnthropicOkHttpClient.fromEnv();

    BetaMessage message = client.beta().messages().create(
        MessageCreateParams.builder()
            .model(Model.CLAUDE_OPUS_5_6)
            .maxTokens(1024L)
            .addBeta(AnthropicBeta.CONTEXT_MANAGEMENT_2025_06_27)
            .addUserMessage("Hello, Claude")
            .build());
}
```